Handing simple follow-up turns to Claude Haiku 5.5 costs the earlier reasoning if the conversation ran on Claude Sonnet 5.5, Claude Opus 5.5, Claude Opus 5, or a Claude Fable or Claude Mythos model of any version. Reasoning from Claude Opus 4.8, Claude Sonnet 5, Claude Haiku 4.5 and older models is retained. A lost `thinking` block never fails the Claude API call: both `prefix_mismatch_behavior` values, `"drop_block"` and `"error"`, yield 200. The dropped block is labeled `model_binding_mismatch`.